**Preventing sandbox code from authenticating as your app**

Code in an agent's sandbox could act as your app, or as one of your service accounts, if it obtained the right JWT: one that satisfies the app's client authentication or matches a federation rule you have set. For sandboxes that call Claude on behalf of a Linked billing customer in the Claude Platform OAuth beta, one rule guards against this. Mount no identity token in the sandbox, and give it no access to a cloud metadata server.